# Inventory: what a message thread holds, and what each request must bring

Engineers adopting message threads (beta, Claude Messages API) often assume that the server remembers everything from the first request. This inventory sorts the state of a data-analysis agent that uses an MCP server and a container.

**Before the first turn: nothing on the server.** In the Python SDK, this call makes no API request:

```python
thread = client.beta.messages.thread(
    model="claude-opus-5-6",
    max_tokens=16000,
)
```

It returns a local helper. The first `thread.send(...)` creates the thread, and each later one is a continue request.

**After the first turn: the conversation.** The API stores it, Claude's reply included, under the response `id`, so continue requests carry only new messages.

**Never stored: MCP server URLs and tokens.** Any request that uses MCP servers has to include `mcp_servers`, whether it is the first turn or the fortieth. The authorization token of each server is allowed to differ from one request to the next, so the agent can swap in a fresh token mid-thread. Everything else in `mcp_servers` has to match the earlier requests.

**Never stored: the container `id`.** The `container` field likewise goes on every request that uses it. Within it, the `skills` are fixed for the life of the thread.

| Item | Sent when | May change mid-thread? |
| --- | --- | --- |
| `mcp_servers` | Every request using them | Only each server's authorization token |
| `container` | Every request using it | Its `skills` may not |

Altering a fixed part, such as a server URL or the `skills`, produces a 400 `thread_fingerprint_mismatch`.